**Where the cron expression of a time-based listener goes**

To make the email-agent demo in `anthropics/claude-agent-sdk-demos` run a listener script every morning at 9am, a developer puts the cron expression `"0 9 * * *"` in the scheduler configuration. The listener's own TypeScript file is the wrong place for it. That file only announces that it reacts to time-based triggers, and the scheduler implementation is responsible for the timing. The "Daily Morning Summary" example follows this split: its `ListenerConfig`, the exported `config` object, sets `event: "scheduled_time"` and carries no schedule.